Model support for compaction, the Claude API's automatic server-side summarization of earlier context, covers these families: Fable / Mythos 5/5.1/5.2, Opus 4.6 and later, and Sonnet 4.6 and later. The feature has beta status, so the TypeScript SDK calls it through the beta namespace with a beta flag. `claude-opus-5-6` falls within the Opus 4.6+ range and can be used:

```typescript
const response = await client.beta.messages.create({
  betas: ["compact-2026-01-12"],
  model: "claude-opus-5-6",
  max_tokens: 16000,
  messages,
  context_management: { edits: [{ type: "compact_20260112" }] },
});
```